`inference_headers` is an object in the per-user JSON that a bootstrap endpoint returns to the Claude for Office add-in. Its entries are extra HTTP headers attached to every request sent to the gateway at `gateway_url`, typically accounting tags for cost allocation, and the add-in treats them as opaque pass-through. Only gateway deployments use it; direct cloud connections ignore it. Reserved headers are dropped: `Authorization`, `x-api-key`, `Content-Type`, `Host`, `Content-Length`, `User-Agent`, `Cookie` and any `anthropic-*`, `x-amz-*` or `x-goog-*` header.

```json
"inference_headers": { "x-application-id": "app123" }
```